# What Makes Claude Duet a Proactive Agent

Work with Claude usually starts when a person has time to ask a question or begin a task. New work keeps arriving while that person is busy, though. Claude Duet is a proactive agent, and it can help during two periods that an ordinary conversation leaves uncovered.

**Before a task is started.** Claude Duet can notice new work or updates and take the first step.

**After the person steps away.** Claude Duet can coordinate work that is already under way, whether the person began it alone or with Claude, and keep it moving when the app is closed.

The first of these changes what a person can ask for. In a Claude chat, help depends on awareness: someone has to know about a problem or an opportunity before asking about it. Claude Duet can keep checking connected apps and the web, so a request can describe work that begins when something changes over time, not only work that begins at the moment of asking.

The form of the help follows from the work itself. Once apps are connected, Claude Duet might create a file, schedule a meeting, or reason through an idea with the user. For that reason the user's part is to describe the desired result, even when unsure whether it is possible.

Acting ahead of the user raises the question of approval. Claude Duet is designed to ask for approval before it takes important steps, but it won't always ask first.